Moving up a security level for AI agent deployments does not have to mean discarding existing controls. In the three-tier scheme of Foundation, Enterprise and Advanced, every tier rests on its predecessor, so the step from Foundation to Enterprise consists of making current controls stronger instead of swapping them out. Anthropic uses these three capability tiers to present the principles in its guide "Zero Trust for AI Agents."